A help desk lead, Ruth, has a ticket from a developer whose network is fine but who keeps seeing `Couldn't verify your organization's policy for cloud sessions` when running Claude Code with `--cloud`. Her notes say a failed policy request names its cause, so the vague wording confuses her.

She should check the version. Before v2.1.296, failed organization policy requests for cloud sessions printed the `Couldn't verify` message too. On those versions it can stand for a proxy refusing with HTTP 403, a server error, or credentials the API didn't accept.

From v2.1.296, a failed request from the shell opens with `Cloud sessions aren't available:` and states the cause. One exception remains: inside a session, commands such as `/teleport` or `/web-setup` still give the `Couldn't verify` message.